The Stack Overflow plugin in the Claude marketplace provides three tools, which its listing names as follows:

- `so_search`
- `get_content`
- `answers`

These are the only tools shown on the plugin's page. They belong to a plugin whose purpose, according to the same listing, is to let AI tools and agents reach trusted developer knowledge from Stack Overflow.